A professor whose law school clinic runs on flags or lighter-touch supervision has no formal queue to look at, and someone who asks for one should be told so. Anthropic's legal-clinic plugin handles this case by directing Claude to explain three things: the clinic is configured for flags or lighter-touch supervision, no formal queue exists, and moving to one means editing Supervision style in `CLAUDE.md`. This instruction belongs to the `supervisor-review-queue` skill and applies whenever the clinic has not chosen "formal review queue".